A chat feature in a product, such as an assistant that answers questions about recipes, needs a way to get what the user typed to Claude. On the Claude API, conversational interactions like this one are handled by sending the messages with the HTTP method and path below.

```http
POST /v1/messages
```

That endpoint belongs to the Messages API.